A game studio's build-status MCP server sits behind an MCP tunnel in Claude Enterprise. Sign-in fails because the private identity provider advertises internal hostnames. The developer would like to tell Claude the right URLs directly and avoid touching anything the servers publish.

**Tunnel OAuth configuration** does this. It is one of two methods for OAuth through an MCP tunnel, the other being split metadata. A setting on the connector holds the endpoint URLs. The two metadata documents that Claude reads by default, the authorization server's metadata and the MCP server's `/.well-known/oauth-protected-resource`, stay as they are.

The cost falls on existing users. Tunnel OAuth configuration needs a new connector, so members who are already connected have to connect again, and the studio should warn them. The method also requires a tunnel route to the authorization server, through which Claude makes its calls.